**Q: My parser loops over the content of a web search tool result from the Claude API beta. That content is always a list of results, isn't it?**

No. The beta Messages reference defines that content, `BetaWebSearchToolResultBlockContent`, as one of two shapes. It is either an error object, `BetaWebSearchToolResultErrorObject`, or an array of `BetaWebSearchResultBlock` results.

A parser should therefore check which shape it received before iterating. When it is the array, each element has `type: "web_search_result"` along with `encrypted_content`, `page_age`, `title` and `url`. When it is the error object, there is a single object in place of the array, so a loop written for result blocks does not apply.